**Asked by an open-source maintainer:** Contributors hate naming complaints, so my Claude Sonnet 5 review bot has to filter its own output in one go. Telling it to stick to "important" stuff feels fuzzy. Better wording?

**Answer:** Your instinct is right. When Claude Sonnet 5 self-filters in a single pass, define the reporting threshold concretely and avoid qualitative terms such as "important." An example that fits your case:

```text
report any bugs that could cause incorrect behavior, a test failure, or a misleading result; only omit nits like pure style or naming preferences.
```

This names the consequences that make a bug reportable and limits omissions to nits such as style and naming. A concrete bar matters because Claude Sonnet 5 might leave out findings it judges to be below whatever threshold you state.